Credentials can leak into the log of the Claude Managed Agents dispatcher `cma-dispatcher` through Go's HTTP/2 debug output. Sent request headers and up to 256 bytes per received body chunk go to standard error, and these can hold the environment key, work item secrets and the Kubernetes token (under `preflight`, your kubeconfig's, if it uses one). The cause is `http2debug=1` or `http2debug=2` in `GODEBUG`, and value 2 can additionally reveal pod tokens, assignment nonces and the beginning of work items handed out. Remove the setting wherever real credentials are in use. A startup WARN line from `serve` and `preflight` signals it.